**Question:** A customer linked through Claude Platform OAuth asked us to make sure they never overspend. Should someone on our team watch their token count in the Console and shut them off at a threshold?

**Answer:** No. In linked billing (beta), limiting usage is the job of the customer's own spend caps, so point the customer to those. As the app owner, you shouldn't use the figures on the Claude Console's User profiles page to stop a customer's usage at an amount you choose.

Those figures also trail reality: they refresh about once an hour, and a request can take a few hours to appear. The page doesn't show what the customer paid or their rates, either.